**Checklist for the Argo CD Application behind a Claude Enterprise MCP tunnel install? I was going to repurpose the one we have.**

Don't repurpose it if it belongs to a running tunnel stack, because reusing that Application replaces the stack. Create an Application for the new install and set three things:

* **Name:** the install's name, from the step where you stored the connect token.
* **Destination:** the namespace with that same name.
* **Values:** your chart values, placed under `helm.valuesObject` in the `source` block.

Keep the setup token's Secret out of the Application's manifests, and `tunnel-ca` as well if you use the **Your own CA** option. Pin the chart that you verified before you sync.